Kwame maintains a Zoom integration for a tutoring business. He wants his code to set up a sign-up for events, check what a user or account is signed up for, and cancel when a tutor leaves.

In the Zoom Marketplace API these are event subscriptions, and one path handles all three actions, depending on the HTTP method. The Zoom plugin in Anthropic's `knowledge-work-plugins` repository lists them as follows:

```
POST   /marketplace/app/event_subscription   createEventSubscription
GET    /marketplace/app/event_subscription   getUserEventSubscriptions
DELETE /marketplace/app/event_subscription   unSubscribeEventSubscription
```

POST creates an event subscription. GET gets a user or account event subscription. DELETE on this path unsubscribes an app event subscription. The path begins with the singular `/marketplace/app/`, not `/marketplace/apps/`, so Kwame copies it exactly and adds the base URL `https://api.zoom.us/v2` in front.